Claude Code Setup, a plugin in the claude.com marketplace, provides an automation recommender that the user invokes with a prompt. Its listing offers three sample prompts: "recommend automations for this project", "help me set up Claude Code" and "what hooks should I use?" In response, the plugin analyzes the codebase and surfaces recommendations for Claude Code automations suited to that project.